**What Claude can look up through the PointOne connector**

The PointOne connector gives Claude access to the signed-in user's workspace in PointOne, an AI-powered timekeeping and billing-compliance platform for law firms. Inside that workspace, Claude can do five kinds of lookup and review work: find clients and matters, review billing guidelines and classification codes, summarize time, check existing compliance findings, and view active timers. Each of these actions stays subject to the user's permissions, firm settings, ownership restrictions, and ethical walls.